**Subtasks chosen at runtime**

Two different inputs may call for two different ways of dividing the work. A workflow that follows the input in this way has to create its subtasks while it runs, which simple parallelization does not do, because its subtasks are pre-defined. Letting a central LLM derive the subtasks from each input and pass them to worker LLMs is the defining trait of the orchestrator-workers pattern in the Claude Cookbook, and it is why the pattern adapts better than pre-defined parallel workflows.